"No Claude API message in the body" describes a failure that Claude Code does not retry further. It occurs when a streaming request has failed, Claude Code retries it without streaming, and that non-streaming retry gets a success status even though the body holds no Claude API message. Claude Code ends the turn with that error.